A freelance developer works from a home office where a file server and a printer share the network with his workstation. He has allowed every subdomain of a vendor's site for his sandboxed agent, and he asks whether that could expose the machines next to him. It could. Anthropic Sandbox Runtime (srt) runs a resolved-address check before a direct dial, which stops allowed hostnames from pointing at loopback, link-local, the host's own addresses or an IP in `deniedDomains`. Other private ranges are covered only when the user lists them in `deniedResolvedAddresses`. Without that listing, a wildcard entry on a domain whose DNS he does not control can be aimed at services on his LAN. Since the vendor controls that DNS, he adds his LAN's private range to `deniedResolvedAddresses`.